A missing connector should lead to a manual fallback and not to a silent failure: that is the behavior promised to users when they set up Anthropic's regulatory-legal plugin. The connectors in question cover Slack, subscriptions to regulatory feeds, and document storage in Google Drive, SharePoint or Box. The list of integrations and the fallback promise both appear in the plugin's cold-start-interview skill, published in the anthropics/claude-for-legal GitHub repository.